The developer of a wine-pairing assistant on the Claude API has learned never to edit a conversation in progress. Now one request must go to Claude Opus 4.7, which rejects `role: "system"` messages with a 400 error, and reshaping that request looks like breaking the rule.

It's safe in this case. The rule comes from the prefix check, part of preserved thinking, which ties a thinking block to the `system`, `tools`, and messages before it. On the Claude API, that check skips models without preserved thinking, such as Opus 4.7, and skips their blocks as well.

For such a request, the developer can leave out the system messages and move the needed instructions or tool changes into the top-level system prompt and tools. The change must stay temporary: back on a model that accepts system messages, send the full stored history with the original prompt and tools.